**Does a pile of expired reminders make requests more expensive?**

It does not. Once a one-turn reminder has expired, the Claude API renders nothing for it and counts zero input tokens for it, so thirty old copies cost the same as none. Removing or altering one does have a price on models with preserved thinking, such as Opus 5.5: thinking blocks are signed against every message before them, expired reminders included, so the reasoning after that point becomes invalid. Replay all copies with identical bytes. These reminders are turn-scoped system messages, marked with `clear_at` under beta `mid-conversation-system-clear-at-2026-08-21`.